**Fetching, listing, updating and deleting Zoom Phone numbers**

Updating a Zoom Phone number and deleting unassigned numbers use the singular resource `number`, giving `phone:update:number` and `phone:delete:number`. Listing numbers uses `phone:read:list_numbers`. Fetching one number is the case to spell carefully: the granular OAuth scopes reference in the Zoom plugin (anthropics/knowledge-work-plugins) writes its resource in the plural, as `phone:read:numbers`. Each of these scopes is completed by `:admin` or `:master`.

```
phone:update:number:master
phone:delete:number:master
phone:read:list_numbers:master
phone:read:numbers:master
```